Lena, a QA engineer, opens a new Code session in Claude Desktop on third-party (3P) and finds three surprises. A plugin runs a hook she hasn't seen, a plugin she never installed is present, and another plugin has vanished along with its saved options.

Automatic plugin updates, which Claude Code makes in local Code sessions in Claude Desktop 7.37095.0 or later when a marketplace has auto-update on, can produce all three. The new version's hooks and MCP servers run, at the latest, when the user's next Code session starts. Claude Code also installs any missing plugins that the new version depends on. Finally, a marketplace can have Claude Code uninstall a plugin that it stops listing, and that uninstall deletes the plugin's saved options and data folder.

Lena's administrator can stop the updates with a key such as `disableAutoUpdates` set to `true`, which also stops Claude Desktop's own updates.